Midway through a long refactoring session with Claude Code on Amazon Bedrock, Yusuf's administrator replaces his AWS access key. Yusuf saves the new key with `aws configure` in another terminal, then worries that the running session will keep sending the old one it has in memory.

Claude Code does hold resolved AWS credentials in an in-memory cache, normally until five minutes before they expire, or for an hour when they have no expiration. A credential error from the API overrides that schedule. The error clears the cache, and the retry goes back to the AWS default credential provider chain for fresh credentials. That chain reads the `default` profile in `~/.aws/credentials`, where `aws configure` saved his new key.

This cache doesn't cover an Amazon Bedrock API key, which bypasses the provider chain.